**Q: Can I put the plugin's name, like `code-review-helper`, in the URL of Claude's Get Plugin endpoint?**

That slot is meant for the ID rather than the name. In `GET /v1/organizations/plugins/{plugin_id}`, the `plugin_id` path parameter is a string holding the Plugin's ID, which starts with the prefix `plugin_`. An example is `plugin_01JyHfbRkZvD1gW7oTqXc3Ne`, giving this path:

```
GET /v1/organizations/plugins/plugin_01JyHfbRkZvD1gW7oTqXc3Ne
```

A value like `code-review-helper` shows up in the response's `name` field, while the `plugin_` ID shows up in `id`. Watch for lookalike identifiers too: version IDs begin with `pluginver_` and marketplace IDs begin with `marketplace_`. This endpoint belongs to the Plugins API, which is limited to Claude Enterprise organizations and is unavailable where HIPAA readiness is enabled.